**Turn one works, turn four throws a 400 on Claude Sonnet 5.6. We pass the thinking blocks back untouched. All we do is shorten the first user message to save space. Could that be it?**

Yes, that edit can cause it. On Claude Sonnet 5.6, preserving the thinking blocks themselves isn't enough. When a Messages API request sends thinking blocks back, everything that comes before them has to stay unchanged, and a request that breaks this rule can return a 400 error.

Your shortened first message sits ahead of the thinking blocks from later replies, so it counts as a change. Send earlier turns exactly as they were originally sent. The same applies to any other modification of content that precedes a returned thinking block in a multi-turn conversation with Claude Sonnet 5.6.